# Decision Guide: Is Claude Motion Right for This Job?

Claude Motion is the Claude feature that turns your content into short animations. Three questions show whether it suits a given task.

## 1. What does the finished piece need to show?

| The need | Fit |
|---|---|
| An explainer for an all-hands meeting | Good fit |
| An animated chart for a board deck | Good fit |
| A product walkthrough for customer onboarding | Good fit |
| Realistic footage of a place or event | Not a fit |
| A realistic person on screen | Not a fit |

The last two rows fail for the same reason. Claude Motion works without a video generation model, so realistic footage and people are not something it creates.

## 2. Does your plan include it?

The feature is in beta and is offered on two plans.

- **Team:** enabled by default.
- **Enterprise:** disabled by default. It stays off until an owner enables it in **Organization settings > Artifacts**.

An Enterprise member who wants to animate a pricing comparison for a sales kickoff depends on an owner having switched the feature on first.

## 3. Is there room in your usage limit?

Animations are not metered separately. Work in Claude Motion draws on the same plan usage limits as everything else you do with Claude. A longer or more complex animation takes up more of the limit than a typical message does, so length and complexity are worth deciding before you ask Claude to build it.